**Unused credentials** are the only ones revoked after a Claude Enterprise MCP tunnel domain or ID fix, and two limits apply. First, a certificate authority (CA) is revoked only on the wrong tunnel, meaning the other tunnel that became involved, and not on the correct one. Second, on the wrong tunnel, every token or CA that one of its installs still uses stays. Revoking a CA that is in use makes that install's requests fail immediately.